**Q: So the analytics feature in MakeBox for Pinterest predicts how my next Pins will perform?**

It does not. The `pinterest-insights` component in the MakeBox for Pinterest plugin for Claude reads Pinterest analytics, top Pins and trends through MakeBox for Pinterest and explains them in plain terms. Its description rules out prediction explicitly: the explanations come "without forecasts or promised results." You can use it to understand your figures, see which Pins rank at the top and look at trends, but projecting future performance or guaranteeing an outcome is outside what it offers.